Not every change that breaks the Claude API prompt cache also breaks thinking blocks. On models with preserved thinking, editing tools, the system prompt or an earlier message invalidates the thinking blocks that follow. Two adjustments leave those blocks valid even when the cache is invalidated: a different effort level, and a different `tool_choice` (written `ToolChoice` in C# and Go, and `toolChoice` in Java and PHP).